On Monday a teammate added a workspace to the company's trace export without touching the Terraform code. On Tuesday the release engineer runs a plan for an unrelated change and finds a proposal to take that workspace out again.

This is how the Anthropic Terraform provider treats the `workspaces` list of an `anthropic_beta_telemetry_destination`, the resource for an OpenTelemetry destination. A workspace added to or removed from the list outside Terraform shows in the plan, and the apply undoes that change. Undoing it can start or stop that workspace's export, so applying here could cut off the spans the teammate wanted.

If the list is meant to be managed outside Terraform, the engineer tells Terraform to leave it alone by adding this to the resource:

```terraform
lifecycle { ignore_changes = [workspaces] }
```